# Worked example: web search is blocked while chat works

An agency runs Claude Desktop connected to Claude for Government and has web search turned on for the organization. One analyst on a Mac can chat normally but has no web search.

**Symptom.** Under **Plugins > Connectors** (**Customize > Connectors** on earlier versions of the app), **Web Search** shows as not connected, and selecting **Connect** fails.

**Evidence.** The administrator opens the app's log, which records each failed attempt and any block page the network returned. On macOS it is here:

```
~/Library/Logs/Claude-3p/main.log
```

A Windows device keeps it at `%LOCALAPPDATA%\Claude-3p\logs\main.log`. Linux uses `~/.config/Claude-3p/logs/main.log`, or `~/.config/Claude/logs/main.log` until the app is configured.

**Cause.** The network team points out that the Claude for Government host is already allowed. That doesn't rule out the network. Claude Desktop connects to web search on that host over HTTPS, and a firewall or secure web gateway that filters by application can classify the connection as Model Context Protocol (MCP) traffic and block it even though the host is permitted.

**Fix.** The network team allows this traffic to the Claude for Government host for the affected users. The analyst then selects **Connect** next to **Web Search**, or restarts the app.

**A different host, a different error.** Other messages point at `downloads.claude.ai` instead. **Couldn't download Claude's workspace**, **Failed to start Claude's workspace** with a download error under it, **Couldn't download Claude Code**, and **Couldn't install Claude Code** all mean the app couldn't get a complete, verified copy of the Cowork workspace or the agent helper (the component holding Claude Code) from that host. Before Claude Desktop 6.6395.0, Chat and Cowork worded the session failure as "Host Claude Code binary not available".